**Why a commit trailer says `Claude` or `Claude Code` with no version**

Suppose you run Claude Code against a third-party model through a custom `ANTHROPIC_BASE_URL`. The model ID matches no Claude model, so commits are credited like this:

```
Co-Authored-By: Claude Code <noreply@anthropic.com>
```

A different case yields the bare name `Claude`: the model is identified as a Claude model, yet its precise version is unconfirmed. Both are fallbacks for the model name in the default commit trailer, the one in effect when the `attribution.commit` setting has no value.